Since switching his chat widget to streaming, Ivan finds that some traces hold the prompt but not the reply, even though Full content, the setting that puts message text on spans, is on.

The reply is the `gen_ai.output.messages` attribute on the OpenTelemetry span `anthropic.messages.create`. It needs Full content, and on a streamed Messages request each emitter has a further condition.

The Anthropic SDK's span has the attribute only when the application reads the stream in the way that the "Tracing a stream" guidance describes. The Claude API's span, on a stream that fails or that the application stops, has it only when the API had already finished the response.

Ivan checks the span kind first. A gap on a `CLIENT` span, from the SDK, points to how his code reads the stream. A gap on a `SERVER` span, from the API, fits a visitor stopping the reply early.